"Where do I even start?" asks a new support engineer at a shipping-label automation company. A wholesaler she looks after was sent a link to apply to Anthropic, and its record on the Claude API still doesn't show the go-ahead.

She is looking at a user profile whose `data_retention_exemption` status isn't `active`. That status tells a platform whether an end customer is approved for zero data retention (ZDR), and the response carries no reason when it's anything else. Rereading the JSON won't explain it.

The first check is a question to the wholesaler: is your application in review, was it declined, or is it still approved? Anthropic's review can take several weeks, and an approval can also be withdrawn. Meanwhile the wholesaler's requests remain in the workspace with 30-day retention. Further checks, beginning with how the profile was linked, come after this answer.